**A sublabel that was not blocked**

Listing a parent Purview label for the Microsoft 365 connector in Claude Desktop on 3P (third-party) leaves its sublabels uncovered. To make the connector refuse to read or change files and email under each one, an administrator adds them individually, identified by GUID rather than by name, with `block` as the only available action. These values go in the required `labelId` and `effect` fields of `sensitivityLabels` on the `microsoft365` entry in `managedMcpServers`.

```json
{
  "sensitivityLabels": [
    { "labelId": "<parent-guid>", "effect": "block" },
    { "labelId": "<sublabel-guid>", "effect": "block" }
  ]
}
```